Lena's game studio compiles an engine that needs far more memory than 16 GB. She likes directing Claude from the browser, but the build keeps getting stopped in Claude Code cloud sessions, which in Anthropic-hosted environments have approximate, changeable ceilings of 4 vCPUs, 16 GB of RAM, and 30 GB of disk.

Two options fit workloads beyond those limits. Remote Control connects the web and mobile interfaces to a Claude Code session on her own machine, so the build runs on her hardware, with that machine's network and files instead of a cloud environment. Alternatively, the studio can run cloud sessions in a self-hosted environment, on compute the organization operates. Cloud sessions themselves are available on Pro, Max, Ultra, and Team plans, and for Enterprise users with a seat that includes Claude Code.